A customer of a small software company emails the support inbox asking for everything the company holds about her. Priya, the company's only in-house lawyer, has to answer on a deadline and wants help getting through each step in order.

The dsar-response skill covers this. It belongs to the Privacy Counsel Plugin (privacy-legal) in Anthropic's GitHub repository anthropics/claude-for-legal. It walks through a Data Subject Access Request (DSAR), or a deletion, portability or correction request, and drafts the response. The work has four parts: verifying identity, locating data system by system, assessing exemptions, and drafting the acknowledgment and substantive response letters. The skill exists because a DSAR has a deadline set by the applicable regime, a process, and many places to go wrong. Priya receives drafts for attorney review, and she decides what goes out.